Choosing which image, video or audio model suits a given job is a decision that users of Runway Creative do not have to make, according to Runway's listing on the Claude Marketplace. Under the heading "The right model for every task," Runway says the best option is picked from its own models and those of other leading labs. The picking is done by Runway Agent, which is powered by Claude.